A podcast-transcript summarizer has a small helper module that works with the raw HTTP response from Claude calls, and its functions carry type annotations. After the developer installs version 1.x of the `anthropic` Python SDK, the helper's import fails.

The helper refers to `LegacyAPIResponse`, a class from `_legacy_response` that existed in 0.x. That class is removed in 1.x, so every import of it and every annotation that names it must change. The places that ask the SDK for raw responses, recognizable by `with_raw_response`, need review in the same pass.

```bash
rg -n -F -e LegacyAPIResponse -e _legacy_response -e with_raw_response src/
```

She keeps the hit list as a checklist and re-runs the search when she finishes. Running `pyright` or `mypy` with 1.x installed is a useful cross-check, since a type checker flags nearly all required edits.